**Q: Anthropic already offered self-hosted sandboxes. Why bother letting customers host all of Managed Agents?**

Anthropic's stated reason, given when it announced self-hosted Claude Managed Agents in November 2026, is that agents have become more capable and are taking on more critical work. Its examples are fixing broken builds, testing releases, triaging alerts, and working through bug backlogs. Agents doing these jobs run unattended on a company's code and need access to its internal systems. For agents with that level of access, Anthropic says, some teams want the whole service in their own environment, and hosting only the sandbox where agent code runs doesn't cover that. Before this private beta release, those teams had to build the platform themselves.